**Two small functions that don't deserve their own program**

Lucía's bakery-ordering app already has functions that check flour stock and estimate delivery times. She wants her Claude Agent SDK agent to call them. Her first plan was to move them into a second program, launch it beside the app, and keep both running, which felt heavy for so little code.

An SDK MCP server removes the second program. MCP, the Model Context Protocol, is the open standard for connecting agents to tools, and its servers can run as local processes, connect over HTTP, or execute directly within an SDK application. An SDK MCP server is that last kind: you define custom tools right in your application code instead of running a separate server process.

It is the option the Claude Agent SDK offers when you build the tools yourself in code. Lucía still grants permission for them, using `allowedTools` entries named `mcp__<server-name>__<tool-name>`.